A contract developer has been asked to prototype per-employee tools for the Claude add-in in Office, but her account in the client's directory isn't ready. She wants to try the server on her laptop today.

The Python reference bootstrap server for Claude in Office, in Anthropic's `anthropics/financial-services` repository, can run locally with a fake token instead of a real Entra ID token:

```bash
pip install -r requirements.txt
export TENANT_ID=dev-tenant
TOKEN=$(python mint_dev_token.py --oid alice --group investment-banking)
DEV_JWKS_PATH=dev_jwks.json python app.py &
```

`TENANT_ID` is set to `dev-tenant`. The script `mint_dev_token.py` creates the token from its `--oid` and `--group` flags; `alice` and `investment-banking` are the README's sample values. Starting the server with `DEV_JWKS_PATH=dev_jwks.json` makes it trust a self-issued signing key instead of Microsoft's. The README warns never to set that variable in a deployed environment.